**Q: Newbie here. I kept my OpenAI client code and aimed it at Claude. I read that adaptive thinking lets Claude decide how much to think, so should I set the type to `"adaptive"`?**

Not on that route. A request through Claude's OpenAI SDK compatibility endpoint, which lets OpenAI client code call Claude, fails with a 400 error when the thinking type is `"adaptive"`.

You understood the feature correctly: with adaptive thinking, Claude determines whether and how much to think. The value belongs to the Messages API (`messages/create`), where models such as Claude Opus 5.5 accept it:

```json
"thinking": {"type": "adaptive"}
```

To send that setting, call the Messages API. To stay with your OpenAI client, take `"adaptive"` out and pick from the values that Anthropic's OpenAI SDK compatibility guide lists as working.